**Rhizome AI: An Overview of the Plugin**

Rhizome AI is a plugin listed in the Claude Marketplace on claude.com, where it can be added to Claude. Its subject is regulatory research on health authorities, which the listing abbreviates as HA. According to the listing, Rhizome answers any question about the FDA, the EMA or another health authority, with exact, page-level citations and exhaustive research.

The listing calls Rhizome an "AI Regulatory Coworker." It says that Rhizome researches comprehensively and builds its answers on facts that it can directly tie to more than 130 indexed health authority databases.

Four customer uses are named in the listing. Customers build regulatory strategies with Rhizome, and they use it to understand clinical expectations. They also keep an eye on competitive intelligence with it, and they write and review documents that face a health authority.

The plugin provides ten tools. Six of them share the prefix `rhizome_conversation_`, one is named `get_rhizome_conversation`, and three have names that refer to documents, search and datasets:

```
rhizome_conversation_message
rhizome_conversation_wait
rhizome_conversation_read
rhizome_conversation_list
get_rhizome_conversation
rhizome_document_read
rhizome_search
rhizome_dataset_list
rhizome_conversation_display
rhizome_conversation_stop
```